"Invalid configuration" is the only message in a pull request that a volunteer reviewer is reading, and three different checks all return it. Further down, the same code decides what to do by searching an error's wording for a phrase.

Both patterns break rules in the CLAUDE.md contributor guide of Anthropic's anthropic-sdk-rust repository. The guide requires error text to be actionable, meaning that it names the option, where its value came from, and the fix. Each failed check has its own message, and that message contains the actual value unless the value is a secret. So the reviewer asks for three separate messages.

For the string search, the guide says never to tell failures apart by matching the text of an error, because that text "changes without notice." A failure that callers may handle separately has a type or value to match on instead.